At a logistics company, the platform team routes all Claude Code usage through Amazon Bedrock. One of its mobile engineers, on a current Mac, wants Claude to tap through onboarding screens in the iOS Simulator. He can't find any screen-control option in `/mcp`, although his macOS version is new enough.

His sign-in method explains it. Screen control in the Claude Code CLI is computer use, the built-in `computer-use` MCP server, and it requires authentication through claude.ai. It isn't available with third-party providers such as Amazon Bedrock, Google Cloud's Agent Platform or Microsoft Foundry. To get it, he has to be authenticated through claude.ai on a plan that includes computer use: Pro, Max or Ultra, or Team or Enterprise in public beta. The CLI also needs macOS 14 or later and an interactive session.